A wealth advisor in Tucson has just been handed nine account statements by a couple thinking of moving their savings to her firm. She wonders whether the software will open them one at a time while she waits.

Anthropic's Claude for Financial Advisors plugin handles this in Step 2, Clean the Files, of its prospect-intake skill. The skill directs Claude to dispatch one `claude-for-financial-advisors:statement-extract` subagent, a helper agent that reads a single document, for each file. All the calls go out in one message so the pile is read concurrently. For her nine statements, that means nine `Agent(claude-for-financial-advisors:statement-extract)` calls in the same response. Each runs in the foreground, set as follows:

```
run_in_background: false
```

Running in the foreground means every file's record comes back as its call's result within the same turn.